A user with a pay question might want a figure for one role in one place, might have a CSV or a set of comp bands to review, or might want to model an equity grant, such as a refresh grant of 10K shares over 4 years at a $50 stock price. These three starting points are the input options (single role analysis, uploaded comp data and equity modeling) accepted by `/comp-analysis`, a skill in the HR plugin in Anthropic's anthropics/knowledge-work-plugins repository.